# How to rank projects by list-price value over a month with Get Project Usage

This procedure uses the Claude API endpoint `GET /v1/organizations/analytics/projects`, which needs a Claude Enterprise plan and an API key with the `read:analytics` scope.

**1. Open a date range.** Set `starting_date`, an inclusive UTC date in YYYY-MM-DD format, 2026-01-01 or later. This switches on rollup mode, where each entity gets a single row aggregated over the range. Counters that can be added are summed across days. A distinct count is never summed where that could double-count. Depending on the field, its range value is recomputed exactly, approximate (typical error under 2%), null, or, for creation-event counts, a per-day sum that is itself exact.

**2. Close the range.** `ending_date` is exclusive, so all of March ends at `2026-04-01`. It works only alongside `starting_date`, cannot be later than today, and cannot lie more than 366 days after the start. Left out, it becomes today's date, fixed when the first page is served and kept for later pages.

**3. Sort by a metric.** `order_by` accepts `project_id` (the default), `attributed_list_price` and `estimated_overage_spend`; anything else returns 400. The two money fields are allowed only with `starting_date`. With a metric, `order` defaults to `desc`, giving a top-N ranking, so it can be omitted here. For the endpoint's own sort column the default is `asc`.

```bash
curl -G https://api.anthropic.com/v1/organizations/analytics/projects \
    -d starting_date=2026-03-01 \
    -d ending_date=2026-04-01 \
    -d order_by=attributed_list_price \
    -d limit=10 \
    -H 'anthropic-version: 2026-10-21' \
    -H "Authorization: Bearer $ANTHROPIC_API_KEY"
```

**4. Read further if needed.** `limit` sets the page size, from 1 to 1000, with 100 as the default. For ranks 11 to 20, send the request again with `page` set to the opaque cursor found in the response's `next_page` field.